**Razorpay plugin tool set**

The Razorpay plugin for Claude lists 24 tools in its marketplace entry, and every tool name begins with `fetch_`. Together they cover seven areas of merchant data: payments, orders, payment links, QR codes, refunds, settlements and payouts. Examples from the list include `fetch_payment`, `fetch_all_orders`, `fetch_qr_code`, `fetch_refund` and `fetch_all_payouts`.